# Self-assessment: does compaction put your Claude thinking blocks at risk?

Compaction on Claude Platform replaces older messages with a summary, carried in a compaction block. Three questions show whether the rules for preserved thinking affect your application.

**1. Do you return thinking blocks to a model with preserved thinking?** Such a model compares each earlier thinking block with the conversation that produced it, a comparison called the prefix check. An application that never sends thinking back can stop here.

**2. Does anything stay after the summary?** Turns that follow the compaction block are called kept turns. Turns left after a summary you wrote or a cut you made also count as a yes. With no turns kept, the topic does not concern you.

**3. Where do your kept turns come from?** There are two origins:

- With compaction that keeps recent turns, they are the turns you held back from the compaction request.
- With compaction in the background, they are the turns that came in while the API was busy writing the summary.

A yes to the first two questions means the rules apply. The thinking is not automatically lost: the prefix check tolerates a summary standing in for older messages, provided the API wrote it, so kept thinking can remain valid when the remaining conditions are met.

**Availability.** The feature is in beta behind the header `compact-2026-09-04`.

| Item | Values |
|---|---|
| Platforms (all beta) | Claude API, Amazon Bedrock, Claude Platform on AWS, Claude Models on Google Cloud (Google managed), Microsoft Foundry |
| Fable | `claude-fable-5-2`, `claude-fable-5-1` |
| Mythos | `claude-mythos-5-2`, `claude-mythos-5-1` |
| Opus | `claude-opus-5-6`, `claude-opus-5-5` |
| Sonnet | `claude-sonnet-5-6`, `claude-sonnet-5-5` |
| Haiku | `claude-haiku-5-5` |